**The `origin` remote in a non-GitHub checkout**

When you start a Claude Code self-hosted session (public beta, Team and Enterprise plans) with `claude -p --environment` on a repository outside GitHub, the checkout's `origin` remote must meet two rules. Its host has to be a domain name such as `git.example.com`, or an SSH alias for one, and aliases need Claude Code v2.1.329 or later. Its path has to look like `<owner>/<name>`, so a nested path such as `group/subgroup/name` is rejected. A remote that breaks either rule makes the command fail with `requires a git source, but no GitHub remote was detected`.